A Renewal/Retention call, as described by the call-types guide in the Common Room plugin's call-prep skill, has the goal "Secure renewal; address any risk." The guide advises checking three things: the engagement trend, open support tickets and champion status. It also says to quantify the value delivered, using usage stats and outcomes, as justification for renewing. Risk signals are to be addressed directly and proactively, with a retention offer ready if one is needed.